Bjorn is building a staff directory app for a client who supplied only a picture of boxes and connecting lines showing who manages whom. He has started hand-typing the hierarchy into a data file.

Claude can turn unstructured information in an image into structured JSON. The Claude Cookbook did this with an org chart, using the Anthropic Python SDK and `claude-opus-5-5`. The user message held the chart as a base64 image block, followed by this text block:

```python
{
    "type": "text",
    "text": "Turn this org chart into JSON indicating who reports to who. Only output the JSON and nothing else.",
}
```

The result was nested JSON with `name`, `title` and `directReports` fields under a top-level `"President"` key. One branch looked like this:

```json
{
  "name": "Susan Jones",
  "title": "VP Marketing",
  "directReports": [
    {"name": "Alice Johnson", "title": "Manager"},
    {"name": "Tim Moore", "title": "Manager"}
  ]
}
```

Bjorn can send his client's picture with that prompt.